The Kubernetes tier (Tier 3) of the Claude Agent SDK hosting cookbook runs the same agent image that Tier 1, the local Docker tier, builds from `hosting/Dockerfile`. What differs is the machinery around that image. Where the other tiers use a single container or a Modal sandbox, the Kubernetes tier puts a gateway in front of the agent. The gateway gives each session its own pod, and the cluster enforces what that pod can reach.